**Switched to `claude-fable-5-2` on the Claude API. Requests with `computer_20251124` now fail with a 400. Why?**

That tool version isn't accepted there. On Claude Fable 5.2 and Claude Mythos 5.2, the earlier computer use tool, `computer_20251124`, returns a 400 error on every platform except Amazon Bedrock. It is one of four changes from Claude Fable 5.1 that can break code on these models.

The fix is to move your integration to the computer use toolset. Keep the Amazon Bedrock exception in mind when you test: a Claude Fable 5.2 request with `computer_20251124` that avoids this error on Bedrock will still get the 400 on the Claude API.